`mcp_toolset` becomes a valid `definition` in a `tool_addition` block when a request sends two beta headers together: `inline-tools-2026-09-15` and `mcp-client-2026-09-15`. This adds an MCP connector server by value in the middle of a conversation, while its connection details remain in `mcp_servers`. The `mcp-client-2026-09-15` beta is offered on the Claude API and on Claude Models on Google Cloud (Anthropic managed). It includes `mcp-client-2025-11-20` and is sent in place of that header.